**If the Claude API summarizes my conversation for me mid-request, does that feature still qualify for zero data retention?**

Yes, with one caveat. Automatic summarization inside an ordinary request is called threshold compaction: the API condenses older context once input tokens reach your trigger. On `/v1/messages` with `context_management`, this beta feature is eligible for zero data retention, but restrictions apply to Covered Models, so check whether your model falls in that category before assuming the eligibility is unconditional.

As for how the data moves, the compaction runs on the server, its results come back in the API response, and they are round-tripped statelessly through that response. HIPAA is a different status, and for this feature it is "Not eligible."